`mcp_servers` is the field where a Claude Managed Agents agent declares an MCP server by type, name and URL. An `mcp_toolset` entry in `tools` then exposes that server's tools by name, and its default policy is `always_ask`.

```jsonc
"mcp_servers": [{"type": "url", "name": "linear", "url": "https://mcp.linear.app/mcp"}]
"tools": [{"type": "mcp_toolset", "mcp_server_name": "linear"}]
```

Tools that the client executes are declared separately with `"type": "custom"`, and each has a `name`, a `description` and an `input_schema`.